Simpler setup and easier ways to work with colleagues were what legal teams asked for most often after Claude for Legal launched in May, according to Anthropic. On October 28, 2026, the company announced tools for legal work that come ready to use, accept a team's own data and connectors, and can be shared with coworkers elsewhere in the business. These interactive tools are the ready-to-use artifacts in Claude for Legal.